**Timeline: LG CNS Rebuilds a Construction Company's Project Management System**

**Before the project.** A Korean construction company ran its work on a 20-year-old project management system (PMS) that handled every step from winning an order through final settlement. It needed a modern stack, with a fixed deadline and a tightly constrained budget. Anthropic's case study says conventional delivery would have needed at least twice the available time and money, an estimated several billion Korean won, and that offshore development did not change the math.

**Before long context and memory features.** Until the 1M-token context window and memory features arrived, the hardest engineering problem for LG CNS's team was keeping quality from degrading as context accumulated. As a workaround it designed persistent file-based memory and coordination among multiple agents through file handoffs. These patterns anticipated capabilities that Anthropic later shipped natively.

**November 2025.** Delivery of the multi-billion-won, next-generation rebuild began, using Claude Code.

**During the migration.** Backend and frontend conversion ran at the same time on 24/7 parallel tracks. The team converted 2,888 of 2,913 APIs, an API mapping completion rate of 99.1%. It also moved 1,340 screens from MiPlatform, a proprietary legacy UI platform, to React, across a main portal and a partner portal.

**June 2026.** The system went live. The migration took seven months and cost roughly 50% of what a conventional rebuild would have cost.

**At the time of the case study.** LG CNS still treated task decomposition and context chaining as core strategy, because at enterprise scale maintaining context taxonomy and output consistency matters more than raw context length.